**`Mcp-Param-{Name}` headers and invalid characters**

`Mcp-Param-{Name}` headers carry tool parameter values, mirrored from the JSON-RPC body, on Model Context Protocol (MCP) requests over the Streamable HTTP transport. SEP-2243, the MCP proposal created 2026-02-04, says a server MUST reject a request when such a header contains invalid characters. Valid header values use only visible ASCII (0x21-0x7E), space and horizontal tab. Carriage return, line feed, the null character and anything above 0x7F are prohibited. SEP-2243 is Final and kept as a historical record, so the current MCP specification is authoritative.